**Sample message to test Claude Tag's Jira connector?**

Post this in a new thread, in a channel where the **Jira & Confluence** connector is on:

```text
@Claude can you read PROJ-123 from Jira?
```

`PROJ-123` stands in for an issue key, so swap in a real one from a Jira project that Claude's dedicated Atlassian account was added to. A URL works in place of the key, and you can ask for a Confluence page instead of an issue. The test applies to Atlassian Cloud sites connected through Claude Tag. Afterward, the request appears in Atlassian's audit log under the dedicated account.